**Surely I have to parse and clean a fetched page before sending it to Claude for a summary, right?**

The Claude Cookbook recipe for summarizing web pages has no such step. It takes `response.text` from Python's `requests` library exactly as fetched and inserts it into the prompt:

```python
page_content = response.text
prompt = (
    f"<content>{page_content}</content>Please produce a concise summary of the web page content."
)
```

Here `response` is the successful result of `requests.get`. In the recipe's example, Claude Haiku (`claude-haiku-5-5`) was given the unprocessed Wikipedia page on the 96th Academy Awards through the Claude API. It returned a concise summary covering the ceremony's date, host and venue, the top winners, the acting awards and the telecast's reception.